**Q: I'm new to MCP and want to build a little display on top of the Ruby weather example. What fields actually come back from the forecast tool?**

The `get_forecast` tool in the example Model Context Protocol (MCP) weather server for Ruby returns structured content, meaning JSON for applications, with three top-level fields: `latitude`, `longitude` and `periods`. Each entry in the `periods` list has `name`, `temperature`, `temperature_unit`, `wind_speed`, `wind_direction` and `detailed_forecast`. Your display should read those.

The tool also returns text content for the model. It formats each period for reading and joins them with `"\n---\n"`:

```ruby
text = forecast[:periods].map do |period|
  <<~FORECAST.chomp
    #{period[:name]}:
    Temperature: #{period[:temperature]}°#{period[:temperature_unit]}
    Wind: #{period[:wind_speed]} #{period[:wind_direction]}
    Forecast: #{period[:detailed_forecast]}
  FORECAST
end.join("\n---\n")
```